**`Client application is not authorized for this resource`**

`Client application is not authorized for this resource` is an error that can appear during setup of the remote Microsoft 365 connector, the Anthropic-hosted service that gives Claude Desktop on 3P access to Outlook, OneDrive, SharePoint, and Teams data. The cause is on Anthropic's side: the Anthropic allowlist has not yet been updated. The fix is to wait for confirmation of that update. It differs from the `AADSTS50011`, `AADSTS50194`, and `AADSTS65001` errors, which an administrator resolves by correcting the redirect URI, adding the Tenant ID, or completing admin consent.